**Could someone show a full Python example of a code-review agent wired to GitHub in Claude Managed Agents? I learn best from working code.**

This definition uses the Managed Agents beta with `claude-opus-5-6`:

```python
agent = client.beta.agents.create(
    name="Code Reviewer",
    model="claude-opus-5-6",
    system="You are a code review assistant with access to GitHub.",
    mcp_servers=[
        {
            "type": "url",
            "name": "github",
            "url": "https://api.githubcopilot.com/mcp/",
        },
    ],
    tools=[
        {
            "type": "agent_toolset_20260401",
            "configs": [
                {"name": "web_search", "enabled": False},
                {"name": "web_fetch", "enabled": False},
            ],
        },
        {
            "type": "mcp_toolset",
            "mcp_server_name": "github",
        },
    ],
)
```

Notice that `"github"` appears twice. `mcp_servers` declares the server under that name, and the `mcp_toolset` entry in `tools` points back to it through `mcp_server_name`, so the two strings should match. The `agent_toolset_20260401` entry switches off `web_search` and `web_fetch` for this reviewer. No GitHub token appears in the definition; the token for cloning and pushing is passed when you create a session.